**Should I declare every tool up front or add them as they come online? I've seen both approaches recommended.**

Both are right, for different sizes of tool set. The goal under preserved thinking, the Claude API check that ties each `thinking` block to the `system`, `tools` and messages before it on models like Claude Fable 5.2, is to never alter what was already sent. With a small fixed set, build the whole `tools` array before the first request, put `defer_loading: true` on anything that may not be ready, save the array as sent and replay it. With a large catalogue that mostly goes unused, omit not-yet-enabled tools and append each one, deferred and announced with `tool_addition` (beta `mid-conversation-tool-changes-2026-07-01`), when it becomes available. If tool search is in the request, unavailable tools always stay out.